The lead developer on a payments system now uses an AI tool on nearly every working day, and a colleague asks whether that means they can stop checking its output on the most critical parts of the codebase.

According to Anthropic's 2026 Agentic Coding Trends Report, frequent use and unsupervised use are different things. The report states that "the research is clear": AI is a constant collaborator, but using it effectively requires active supervision and validation, especially in high-stakes work. On that view, the lead's answer is to keep supervising what the AI does and validating what it produces. The report singles out high-stakes work as the place where this requirement applies most strongly, and code that moves money is the kind of work the lead would treat that way.